# Refactoring note: from printing text to printing evidence (Claude API C# SDK)

**Before.** A reporting tool showed only Claude's words. One LINQ expression in the Anthropic C# SDK filtered the response down to its text blocks:

```csharp
foreach (var text in response.Content.Select(b => b.Value).OfType<TextBlock>())
{
    Console.WriteLine(text.Text);
}
```

**New requirement.** Requests now include plain text notes, PDFs, custom content documents and `search_result` blocks, and readers want each statement followed by the passage behind it.

**After.** The new loop uses `TryPickText` to pass over anything that isn't text, then walks that block's citations. Since `Citations` is null on a block with nothing cited, `?? []` guards the inner loop.

```csharp
foreach (var block in response.Content)
{
    if (!block.TryPickText(out var text)) continue;
    Console.WriteLine(text.Text);

    foreach (var citation in text.Citations ?? [])
    {
        switch (citation.Value)
        {
            case CitationCharLocation c:
                Console.WriteLine($"{c.CitedText} (chars {c.StartCharIndex}-{c.EndCharIndex})");
                break;
            case CitationPageLocation p:
                Console.WriteLine($"{p.CitedText} (pages {p.StartPageNumber}-{p.EndPageNumber})");
                break;
            case CitationContentBlockLocation b:
                Console.WriteLine($"{b.CitedText} (blocks {b.StartBlockIndex}-{b.EndBlockIndex})");
                break;
            case CitationsSearchResultLocation s:
                Console.WriteLine($"{s.CitedText} ({s.Source})");
                break;
        }
    }
}
```

**Why four cases.** The input that was cited determines the type. A plain text note yields `CitationCharLocation`, a PDF yields `CitationPageLocation`, a custom content document yields `CitationContentBlockLocation`, and a search result yields `CitationsSearchResultLocation`. Every case starts from `CitedText` and then adds its own locator: a character range, a page range, a block range, or the search result's `Source`.